`vaults.update`, `vaults.archive` and `vaults.get` each apply both to a vault and to the credentials inside it on Claude Models on Google Cloud (Anthropic managed). Of these IAM permissions, `vaults.update` authorizes `POST /v1/vaults/{vault_id}` along with creating, changing or deleting a credential. With `vaults.archive`, a caller can use `POST /v1/vaults/{vault_id}/archive` as well as `POST /v1/vaults/{vault_id}/credentials/{credential_id}/archive`. Reading a credential through `GET /v1/vaults/{vault_id}/credentials/{credential_id}` falls under `vaults.get`, which also covers `GET /v1/vaults/{vault_id}`.